**Q: Connected Medidata in Claude, restarted Claude Code. How do I tell if it worked? I don't see it anywhere.**

Run this command in Claude Code:

```
/mcp
```

Look for the Medidata connector in the **claude.ai** section of the list that appears. If it isn't shown there, select **Show unused connectors** at the end of that section.

Should it still be missing, recheck the earlier setup steps. Medidata must be connected in Claude first, and Claude Code must be signed in to the same Claude account. You can run `/login` to switch accounts, and you need to restart Claude Code afterward.